**A checklist for `access_denied`**

`access_denied` on the redirect URI means no connection was made in Claude Platform OAuth linked billing (beta). Work through it in this order:

1. Check the app's **Who can link** setting and **Test users** list.
2. Tell the person that linking didn't complete.
3. Ask them to verify the Claude account they signed in with and their role in the organization they want to link.
4. Send them to approve again with a new pushed authorization request.